**Inline Bedrock policy covering inference profiles**

The inline IAM policy below is the fix that LEARNINGS.md in `anthropics/riv2025-long-horizon-coding-agent-demo` gives for the demo's Bedrock cross-region inference profile problem, where the generated `anthropic.*` wildcard missed `us.anthropic.*`. It allows two invoke actions on four resource patterns; `<ACCOUNT_ID>` is the 12-digit AWS account number.

```json
{
  "Version": "2012-10-17",
  "Statement": [{
    "Effect": "Allow",
    "Action": [
      "bedrock:InvokeModel",
      "bedrock:InvokeModelWithResponseStream"
    ],
    "Resource": [
      "arn:aws:bedrock:*::foundation-model/us.anthropic.*",
      "arn:aws:bedrock:*::foundation-model/anthropic.*",
      "arn:aws:bedrock:*:<ACCOUNT_ID>:inference-profile/*",
      "arn:aws:bedrock:*::foundation-model/*"
    ]
  }]
}
```

A root fix is still listed as needed: `infrastructure/lib/claude-code-stack.ts` should use `us.anthropic.*`, or a wildcard covering both prefixes, in the generated policy resource.